**`CLAUDE_CODE_TOOL_MEMORY_LIMIT` and `CLAUDE_CODE_WEBFETCH_CACHE_TTL_MS`**

`CLAUDE_CODE_TOOL_MEMORY_LIMIT` provides opt-in memory cgroup support for Bash tool commands in Claude Code on Linux, so that a runaway build can't stall the session. `CLAUDE_CODE_WEBFETCH_CACHE_TTL_MS` is an environment variable that configures the TTL (time to live) of the WebFetch session URL cache. Both were added in Claude Code 2.1.233, and the cache's default TTL was left unchanged at 15 minutes.